**Worked Example: Safety Text for a Multi-Site Placebo-Controlled Drug Trial**

Consider a hypothetical phase 3 trial of an investigational new drug. It runs at several sites, enrolls people with a diagnosed disease, stops their current medication before dosing, and assigns some to placebo. The author is drafting Section 8.3 (adverse events and serious adverse events) from the NIH/FDA protocol template in the clinical-trial-protocol skill of Anthropic's anthropics/healthcare repository.

**Matching the design to the template.** Four features of this trial appear on the template's non-exhaustive list of characteristics that call for tailoring: the investigational new drug, the washout from a current medication regimen, placebo use in a population with a diagnosed disease, and multi-site conduct requiring centralized safety oversight. A fifth item applies if the study needs an appropriate toxicity grading scale to be selected.

**Bringing in advice.** Following the template's suggestion, the author develops the text in consultation with the study Medical Monitor. They consider the risks of the drug, the risks of other study procedures and the characteristics of the study population. Had the trial enrolled a vulnerable population such as children, that would be weighed here too.

**Testing the definition.** Suppose a participant has an allergic bronchospasm that needs intensive treatment at home and is never admitted to hospital. The template's example definition of a serious adverse event, taken from 21 CFR 312.32 (a), allows for this. An important medical event that may not result in death, be life-threatening or require hospitalization may still be considered serious when appropriate medical judgment finds that it may jeopardize the participant and may require medical or surgical intervention to prevent a listed serious outcome, such as death or hospitalization. Bronchospasm treated intensively in an emergency room or at home is one named example. The others are blood dyscrasias or convulsions without inpatient hospitalization, and developing drug dependency or drug abuse.